**Walk me through a memory tool exchange**

*I'm adding the memory tool to a support bot on the Claude API and I'd love to picture the whole back-and-forth before coding. Who does what, in which order?*

On Claude 4 and later models, a typical exchange has six steps:

1. The user asks for something, such as help replying to a customer service ticket.
2. Claude calls the `memory` tool with the `view` command on `/memories`.
3. Your application returns the directory listing in a `tool_result` block.
4. Claude views the relevant files, for instance `/memories/customer_service_guidelines.xml`.
5. Your application returns the contents.
6. Claude answers using what it read.

Steps 3 and 5 belong to your code, because the tool is client-side and Claude only requests the operations.